Working with Claude Fable 5 resembles working with a highly capable colleague, according to Anthropic's article "Working with Claude Fable 5 in Claude Cowork." The user explains the situation, agrees on what a strong final result looks like, and then lets the model work. Anthropic says this means less of the user's time goes to checking each step, so more of it can go to deciding what the work should be.